A fitness coach has watched her Instagram follower count move for months without understanding the pattern. She would like a report on how the count is growing, how active her audience is, and which groups of followers show trends she can act on.

The skill for that job is instagram-audience-growth, part of the Instagram Insights – Automations.app plugin in the Claude marketplace. According to the plugin's listing, this skill reports three things: follower growth, audience activity and actionable cohort trends, a cohort being a group within the audience. It draws these from authorized Instagram Insights, the analytics for her professional account.

She gets the skill by selecting "Add to Claude" on the plugin's marketplace page. Like the other eight skills in the plugin, instagram-audience-growth is read-only, and it works from authorized exports or from data already available in her host.